**Q: Making a new Claude Tag environment. Which network level for "any site"? What if I only need a few hosts?**

Pick based on what the work has to reach. For any domain, select **Full**. Don't be thrown when the environment list labels it differently: the same level appears there as **Full access**. If the channel needs only particular hosts, list those hosts in the new environment's network access setting instead.

For context, a Claude Tag environment is the sandboxed compute configuration that a Slack channel's sessions run in, and a new one begins at **Limited access**, which allows a documented set of package registries and developer hosts. Once it's configured, assign it on the workspace's or channel's page under **Advanced > Sessions > Environment**.